**Finding what the model did to an Office document**

An administrator who wants to see which actions Claude took on a workbook, document, presentation or email through Office agents should look at the tool-call level of the trace. Every tool call yields exactly one span of SpanKind INTERNAL, nested under the `agent.stream` span for the model call. That span is named `agent.tool_execution`, and it is the main record of the model's actions on the document. It reaches organizations that export to their own OpenTelemetry collector, an option open to Claude Enterprise and to Amazon Bedrock, Google Vertex AI and gateway deployments.